**Plugin ownership and the ways to take a plugin away**

Ownership decides which removal tools the Claude Enterprise Plugins API offers.

| | Organization-owned | Member-owned |
| --- | --- | --- |
| Reversible withholding | Through installation settings | Not available |
| Side effects of a delete | Installation settings are removed | Shares are withdrawn, and the owner loses it too |

For a member-owned plugin, permanent deletion with `DELETE /v1/organizations/plugins/{plugin_id}` is the only route, and it requires the plugin's marketplace to be `manual`. It works even when that member has already left the organization.